A local history society's research tool gives page references for its modern newsletters but none for parish records from the archive. Both sets are PDFs, and both were sent to Claude with citations enabled, so the developer suspects a bug in the request code.

The difference lies in the files. The parish records are scans: pictures of pages with no extractable text. The Claude API citations feature works on a PDF by extracting its text and chunking that text into sentences. Claude can't cite images, so it can't cite a PDF that is a scan of a document and has no extractable text.

The newsletters contain text content, which is what the PDF document type is best for. Before relying on citations for an archive file, the developer should check whether the PDF has extractable text at all.